The maintainer of a Python script that condenses city council agendas wants its Claude calls processed on US servers. His first guess was to write the wish into the prompt text.

The location belongs in the request parameters instead. In the Anthropic Python SDK, `inference_geo` is a keyword argument of `messages.create`, placed next to `model`, `max_tokens` and `messages`. It controls where model inference runs for that request, and `"us"` keeps inference in US-based infrastructure only.

```python
client = anthropic.Anthropic()

response = client.messages.create(
    model="claude-opus-5-6",
    max_tokens=1024,
    inference_geo="us",
    messages=[
        {"role": "user", "content": "Summarize the key points of this document."}
    ],
)
```

The argument needs a Claude 4.6 or later model, such as `claude-opus-5-6` here. An earlier model returns a 400 error when it receives the parameter. The other accepted value is `"global"`, the default, which lets inference run in any available geography.